Kofi built a bookkeeping assistant on the Claude Agent SDK that serves many small shops from shared infrastructure. The agent calls an invoicing service, and so far he has written the service's API key into a file the agent can read. It works, but the agent also processes documents uploaded by strangers.

He can remove the key from the agent's reach entirely. He runs a proxy outside the agent's environment, and the proxy injects the API key into requests as they pass through. The agent keeps making its API calls but never sees the credential itself. This pattern works for Claude Code as well as Agent SDK applications. It is useful in multi-tenant deployments, where one system serves several customers, and when processing untrusted content. Kofi's service involves both.